**How do I hand-edit a React page after moving my Claude Design project to Claude?**

Pages built in React or plain HTML open and run after a move from standalone Claude Design, but you can't edit them by hand in the Properties or Code panel. If you have edit access, open the page and click "Convert to Artboards" (some pages offer "Convert to Slides" or "Convert to Doc"). With no button available, ask Claude in a chat to rebuild the page as a new design.

Both routes create a new artifact, leave the page as it is, and count toward your usage limits. Try one page first, because behavior such as sorting may not carry over. The button works best on a computer, in Chrome, Edge or Claude Desktop.